**`resources().update(...)`: swapping a mounted repository's GitHub token (Java)**

The `update` method on `client.beta().sessions().resources()` is how the Anthropic Java SDK rotates the GitHub token of a repository that a Claude Managed Agents session has already mounted. A mounted repository is a session resource, and the method changes that resource by sending a new `authorizationToken`. Like other Managed Agents calls, it sits under the `beta()` namespace.

```java
client.beta().sessions().resources().update(repoResourceId, ResourceUpdateParams.builder()
    .sessionId(session.id())
    .authorizationToken("ghp_your_new_github_token")
    .build());
```

Here `repoResourceId` identifies the mounted repository, and `session` is the session that holds it.